**Quick check before I ship our Dockerfile: `EnvironmentWorker` comes from Anthropic's SDK, so the shell commands it runs are confined by Anthropic somehow?**

They aren't. In a Claude Managed Agents self-hosted environment (`config.type: "self_hosted"`), Anthropic runs the agent loop, while bash, file operations and code run in your container. Anthropic cannot sandbox tool execution inside that container, and it cannot verify your image or its supply chain. Both hardening the container and keeping the tool process at least privilege fall to you. In practice, run as non-root, use a read-only root filesystem and drop capabilities. Check what goes into the image yourself as well. In a `cloud` environment, by contrast, Anthropic handles container lifecycle, hardening and networking.